**Q: To email heavy spenders in our Claude Enterprise org, must I join cost rows against a separate user directory?**

No join is needed for the address. When you query the cost endpoint of the Usage and Cost Analytics API with `group_by=["actor"]` and `actor_types=["user_actor"]`, each row contains:

- `group.actor.user_id`, the member's ID
- `group.actor.email_address`, the member's email
- `cost.amount`, the member's spend in minor units (such as cents) of the row's `cost.currency`

Read `cost.currency` before formatting the amount in your message. With the Python SDK, check the actor type first:

```python
import anthropic

client = anthropic.Anthropic()

cost_rows = client.beta.organization.analytics.cost.list(
    starting_at="2026-06-01T00:00:00Z",
    actor_types=["user_actor"],
    group_by=["actor"],
    limit=1000,
)

for cost_row in cost_rows:
    actor = cost_row.group.actor
    if actor is not None and actor.type == "user_actor":
        print(f"{actor.user_id}: {cost_row.cost.amount}")
```